**Does `content_mode` go at the top of the `open_telemetry` dict? I can never remember the nesting in the Anthropic Python SDK.**

It goes one level down, under `traces`. The keys `tracer_provider` and `conversation_id` are the ones that sit at the top. The `open_telemetry` client argument accepts such a dict of OpenTelemetry settings, or `False` to turn spans off for that client:

```python
from anthropic import Anthropic

# provider is your OpenTelemetry TracerProvider
client = Anthropic(
    open_telemetry={"tracer_provider": provider, "traces": {"content_mode": "content"}}
)

quiet_client = Anthropic(open_telemetry=False)
```

The first client sends its spans to `provider` and includes prompts and responses in them, where the default `metadata_only` mode would not. Setting the argument overrides all `ANTHROPIC_OPEN_TELEMETRY*` environment variables, and keys missing from the dict use their defaults.